# Comparison: Inline Messages and a Shared Protocol in Zoom Apps

The Zoom plugin's zoom-apps-sdk skill shows two ways to write messaging code between a Zoom App's main client instance and its meeting instance. Both rest on the same rule of the Zoom Apps SDK: a message is a JSON string, sent as `zoomSdk.postMessage({ payload: JSON.stringify({ type, data }) })` and read in an `onMessage` listener with `JSON.parse(event.payload)`.

The inline style appears in the "Pre-Meeting Settings" pattern, where settings are configured in the main client and used during the meeting. The meeting instance posts `request-settings` from its `onConnect` listener, and the main client replies:

```javascript
zoomSdk.addEventListener('onMessage', async (event) => {
  const msg = JSON.parse(event.payload);
  if (msg.type === 'request-settings') {
    await zoomSdk.postMessage({
      payload: JSON.stringify({ type: 'settings', data: settings })
    });
  }
});
```

The meeting instance then applies the data it receives.

The protocol style follows the skill's recommendation to define a consistent message format. Sending goes through one helper:

```javascript
async function send(type, data = {}) {
  await zoomSdk.postMessage({
    payload: JSON.stringify({ type, data, timestamp: Date.now() })
  });
}
```

| Aspect | Pre-Meeting Settings pattern | Message protocol example |
|---|---|---|
| Type names | String literals in the code | A `MessageType` constant object |
| Types defined or used | `request-settings`, `settings` | `request-settings`, `settings`, `state-update`, `action` |
| Sending | Direct `postMessage` calls | The `send(type, data = {})` helper |
| Fields | `type`, plus `data` in the reply | `type`, `data`, `timestamp` |
| Receiving | An `if` test on `msg.type` | One `onMessage` handler with a `switch` on the type |

The two settings message names are identical in both styles, while the protocol example adds types for state updates and actions.